To see in one place whether a contract passed its checks and who signs when, Anthropic's legal plugin produces a structured report. It gives the document type (such as MSA, NDA, SOW or Amendment), the parties and the number of pages, then a PASS or ISSUES FOUND result, then a signer table:

```markdown
| Order | Signer | Email | Role |
|---|---|---|---|
| 1 | [Name] | [email] | [Party A Authorized Signatory] |
| 2 | [Name] | [email] | [Party B Authorized Signatory] |
```

CC recipients, a status and next steps follow. This "Signature Request" report is the output template of the /signature-request skill in anthropics/knowledge-work-plugins.